A platform lead at a game studio, Wen, has sixty developers and doesn't want to change everyone's coding assistant setup on one morning. For a Claude Desktop third-party (3P) organization, managing Claude Code from the Enterprise Admin Console is rolled out pilot first. After checking the requirements, Wen works in this order:

1. Review the settings already saved in the console.
2. Prepare the connection to the provider or gateway.
3. Move any Claude Code managed settings from developers' computers into the console.
4. Turn on sign-in from Claude Code, for a pilot group first if possible. Otherwise, choose a few developers as the pilot.
5. Remove the managed settings from pilot computers, or keep them beside the console if some are needed.
6. Send pilots the sign-in instructions the same day.
7. Check that the settings apply, then turn on sign-in for everyone else, repeat step 5 on their computers, and send the instructions.